**Getting a grader file watched for edits**

Suppose the eval for a Claude-powered app keeps its grading logic in a file separate from the runner. Edits to that file go unnoticed in `/claude-api hillclimb` unless it is listed in `_state.json.harness_paths`. Without any listing, the hash already takes in the runner and any lockfile located next to it or in the directory it runs from. The contents of `node_modules/` and the interpreter and SDK versions are not covered. The check computing this hash is the eval scaffold's harness-integrity gate.